**How to carry a customer from search results to a hosted checkout**

These steps apply to the shopping agent in Claude for commerce, the open-source reference implementation for commerce agents on Claude. They assume that your store uses a hosted checkout page.

1. **Implement the backend interface.** The shopping agent has a single route into your systems: an interface that you write over your catalog, cart, preferences, order, policy, and fulfillment services. By design, it contains no method that places an order and none that moves money.

2. **Return every detail the customer needs from your tools.** Products, prices, availability, and store terms are stated only when a tool result in the conversation contains them. If you want the agent to quote a price for a pair of running shoes, a tool has to return that price.

3. **Let results appear as UI components.** The agent presents products, comparisons, plans, order status, and the cart as components rendered within the conversation, so the customer sees the shoes and the cart in the place where they asked.

4. **Use product IDs from the current session for cart writes.** A write to the cart is accepted only for a product ID that a catalog tool or an order tool returned in that same session. An ID from anywhere else has to come back from one of those tools first.

5. **Stage the checkout summary.** Checkout produces a summary, and the customer confirms it in your app.

6. **Return the checkout URL from your back end.** The host renders the hosted checkout URL directly. The URL is not passed through the model on its way to the customer.